`disableDesktopLocalSessions` is a key in Claude Code's managed settings that turns off local sessions in Claude Desktop. A local session runs Claude Code on the user's own computer. An administrator sets the key to the JSON Boolean `true` on each user's computer, and it requires Claude Desktop v1.37937.0 or later. With the key in effect, Desktop also refuses an SSH connection back to that same computer. This deployment step is for users who sign in to Desktop with a Claude account.

```json
{
  "disableDesktopLocalSessions": true
}
```